**Q: How carefully do I need to store customers' Claude Linked billing tokens, and what do I do if one leaks or goes missing?**

Guard them as secrets, because whoever holds a customer's access token can bill that customer until it expires. For Linked billing in the Claude Platform OAuth beta, keep each customer's access token, refresh token and both expiry times in a secret store that only the service doing the refreshing can read.

Recovery depends on what happened. For a leaked token, order matters: unlink the customer first, and only then link them again. For a refresh token that you lost, link the customer again.